A restaurant group's controller wants to test a different growth rate in a five-year forecast, only to find the rate typed inside dozens of calculations. One year in the middle of a row also turns out to be calculated differently from the others.

Anthropic's xlsx skill, in the anthropics/skills repository, sets structure rules for financial models, unless the user says otherwise or the existing file already does something else. Every assumption sits in its own labeled cell, and the formulas that use it reference that cell:

```
=B5*(1+$B$6)
```

The skill says never to write `=B5*1.05`, which buries the rate in the formula. It keeps formulas consistent across every projection period, calling a lone edited cell mid-row "the commonest silent error." It also guards denominators that can be zero. With this structure, the controller changes the rate once, in `$B$6`.